A Python report for a veterinary clinic software vendor crashes with `KeyError: 'email_address'` on some Claude Code usage records and runs cleanly on the rest.

The cause is the `actor` field of the Claude Code Analytics API, which says who performed the actions and comes in two forms. A `user_actor` carries `email_address` and represents someone who authenticates through OAuth; this is the most common kind. An `api_actor` carries `api_key_name` and represents someone who authenticates with an API key. The script assumed every record was of the first kind.

Checking the type resolves it:

```python
def actor_label(record):
    actor = record["actor"]
    if actor["type"] == "user_actor":
        return actor["email_address"]
    return actor["api_key_name"]
```

Because an actor can have several records for one day, the report groups by this label and sums them.